The S&P Global `tear-sheet` skill, found in Anthropic's anthropics/financial-services repository, builds company tear sheets for four audience types: equity research, investment banking/M&A, corporate development, and sales/business development. It covers public companies and private companies alike. When a user requests a tear sheet without naming an audience, the skill instructs Claude to ask which of the four is intended.